Disabled thinking on Claude Haiku 5.5 (`thinking: {"type": "disabled"}`, accepted at effort `high` or below) removes `drop_block`, the mode that discards mismatched blocks, but leaves the prefix check in force. That Claude API check still tests the `thinking` blocks already in the history for edits made before them. An edited history sent in this mode with only the beta header was observed to list `thinking_mismatch_allowed`. The client should either keep the history append-only or strip thinking blocks from the edited turn on.